**Repeatedly re-sending a huge prompt just to keep it cached sounds wasteful. How can that save money on Claude Fable 5.2?**

The price of a cache read explains it, and that price depends on the model. As a multiple of base input price:

| Models | Cache read |
|---|---|
| Claude Fable 5.2, Claude Fable 5.1, Claude Mythos 5.2, Claude Mythos 5.1 | 0.025× |
| Claude Opus 5.6, Claude Opus 5.5, Claude Sonnet 5.6, Claude Sonnet 5.5 | 0.05× |
| Other models | 0.1× |

A keep-alive is a `max_tokens: 0` repeat of the previous request, billed only as a cache read. At 0.025× that read is nearly free, while a miss is much more expensive relative to a hit. Hence keep-alives usually beat the 1-hour TTL on those four models, unless pauses regularly approach an hour.